**How do I limit where pages in the built-in browser load resources from and send data to, and are there side effects?**

List the permitted hosts in `allowedEgressHosts` for Claude Desktop on third-party (3P). One side effect always applies: each listed host also becomes reachable by Claude's shell commands and Web Fetch. The rest depends on `builtinBrowserDefaultDomainPolicy`. With `block` on version 20.12914.0 or later, your allowed sites remain open for loading and sending as well. With `allow`, or with `block` on earlier versions, the list also narrows which sites Claude can open. Some connections opened by page scripts go unchecked, so enforce the limit at your firewall or proxy too. On a Claude apps gateway, and before version 19.28495.0, use the earlier key name `coworkEgressAllowedHosts`.